An HTTP 400 response to a request that adds a Workspace member through the Claude API may carry a code particular to that operation. When the beta Create Workspace Member endpoint fails with status 400, check `error.details.error_code` in the response body, because the general HTTP errors can also occur. The endpoint-specific code paired with status 400 is `workspace_member_limit_exceeded`.